Access Transparency is already on by the time a workspace created with Enterprise Frontier Safeguards (EFS) receives its first request, in the organization that carries EFS customers' traffic. Recording is a separate matter. This Compliance API record of Anthropic personnel's access to your data can begin as much as 2 hours after the feature turns on, and access during those hours might go unrecorded. New and existing workspaces share that delay on Claude Platform, Claude Platform on AWS, and Claude Models on Google Cloud (Anthropic managed).